**The `disableDesktopLocalSessions` setting**

`disableDesktopLocalSessions`, when set to `true`, turns off Claude Desktop Code sessions that run on the user's device. An administrator should check one thing beforehand: that the `sshHostAllowlist` in effect on the device, the list of hosts allowed for SSH, permits the hosts users need. Should SSH remote sessions also be off, users are left unable to start either a local session or an SSH session.

```json
{ "disableDesktopLocalSessions": true }
```